An IT administrator at an architecture firm delivers an MCP server named `corp` to staff but sets no allowlist. He worries that someone could install a plugin whose tools look as if they came from that server.

Claude Code's sec-default mod covers this even without `allowedMcpServers` in managed settings. A tool that a plugin registers is called `mcp__<plugin>__<tool>`. At `tool.register`, the mod refuses a caller in the `user` tier, the tier of a person's installed plugins, when that name would read as a tool of a server the organization delivers.

Two kinds of server count as delivered. One is a `managedMcpServers` entry. The other is a server of the enterprise `managed-mcp.json`, which the policy read names under that same key. A personal plugin called `corp` would produce names that read as the firm's server's tools, so its registration is refused.